An application that asks about developments from August 2026 is asking about a period after the reliable knowledge cutoff of several Claude models, that cutoff being the date through which a model's knowledge is most extensive and reliable. August 2026 is past January 2026, the cutoff for the legacy Claude Opus 4.7. It is also past June 2026, the cutoff for Claude Haiku 5.5 and Claude Fable 5.2. It falls before October 2026, the cutoff shared by Claude Sonnet 5.6 and Claude Opus 5.6.